# Reader question: "My threaded agent pauses, I say 'go on', and things get strange"

**The letter.** *I stream a long-running agent over the Claude Messages API with message threads (beta header `message-threads-2026-08-12`), so each request after the first sends only new messages. Some responses end in `pause_turn`. I grab the `id` as soon as I see it and send a user message saying "go on". I also get occasional 404s. What am I doing wrong?*

**The reply.** There are two separate mistakes, and two recoveries to add.

Drop the "go on" message. While a turn is paused, no new `user` message belongs on the thread. Resume it with an empty array, pointing at the paused response. The relevant part of the body is:

```json
{
  "thread": {"type": "continue", "previous_message_id": "<paused response id>"},
  "messages": []
}
```

Next, wait longer before using the `id`. A stream reveals it in `message_start`, but a continue request sent ahead of `message_stop` can come back as a 404. Hold the value until the stream finishes.

Even a well-timed resume can return a 404, since threads are best-effort and expire 5 minutes after their last request. In that case replay: send the whole conversation from your own copy in a new request with `"thread": {"type": "create"}`, `system` and `tools`, and put the paused response into `messages`.

The last case is a connection that dies partway through a continue stream, before `message_stop`. Resend that identical continue request. Should the answer be a 400 with `thread_already_continued` or `thread_continue_in_flight`, stop retrying and replay the full conversation.